Hana, a research assistant, wrote a small script with the Claude Agent SDK that pulls notes from her lab's project tracker through an MCP (Model Context Protocol) server. The tracker's tools never get used, and when she prints the server's status she sees `needs-auth`.

That status means Claude Code found no sign-in it can use for the server. The agent run continues anyway, without the tracker's tools. Hana has two ways to fix it. She can pass a token in the server's `headers`, for example `"headers": {"Authorization": f"Bearer {access_token}"}` in Python. Alternatively, she can sign in to the server from an interactive Claude Code session before the run. That session has to be on the same machine that runs her script. The SDK itself won't open a browser to sign her in.